**Can I simply ignore tool calls I no longer want after interrupting a Managed Agents session?**

No, each one needs an answer. After a `user.interrupt` in Claude Managed Agents (beta), a tool call from a workflow run's thread (one of the agents in a background multi-agent program) might still wait on your client. Canceling is itself a reply, and its form depends on the call. Deny a call that asks for confirmation by sending `user.tool_confirmation` with `result` set to `"deny"`. For an allowed custom tool call, send a result with `is_error` set to `true` and text in `content` that gives the reason. In Python, where `event` is the `agent.custom_tool_use`:

```python
client.beta.sessions.events.send(
    session_id,
    events=[{
        "type": "user.custom_tool_result",
        "custom_tool_use_id": event.id,
        "is_error": True,
        "content": [{"type": "text", "text": "Canceled: the export is no longer needed."}],
    }],
)
```